# Briefing: FTC Topics Tracked by the Privacy Counsel Plugin

**Scope.** This briefing covers FTC-related entries in the Privacy Currency Watch, a reference file of the privacy-legal plugin in Anthropic's claude-for-legal repository. The file was last verified on 2026-05-10, and the characterizations below are the file's own.

**AI training.** In FTC v. Humor Rainbow/OkCupid, dated March 2026, sharing user data with a third party for AI training without disclosing it was treated as a §5 violation. The watch list says to raise the case whenever a data processing agreement (DPA) review or a privacy policy review involves AI training pathways.

**Health data.** The FTC has read the Health Breach Notification Rule expansively, according to the watch list, which cites three settlements: GoodRx, BetterHelp and Premom. The advice is to verify the rule's current scope.

**Dark patterns.** A third enforcement trend is the FTC's pattern of treating confusing consent flows as deceptive. Here the file asks for a check of the agency's current enforcement posture.

**Children's privacy.** Separately from the three enforcement trends, the watch list summarizes four major changes in the 2025 Amendments to COPPA, the children's online privacy rule at 16 CFR Part 312:

1. Biometric identifiers and government IDs now count as "personal information".
2. Third-party disclosure tied to targeted advertising requires separate verifiable parental consent.
3. A written information security program is mandatory.
4. Indefinite retention is prohibited.

For COPPA, the place named for verification is the FTC's page on the rule. The entries differ in what they ask of a reviewer: the OkCupid case is something to flag, while the health data, dark pattern and COPPA entries call for verification.